# Real Glean compared with Glean-compatible backends

The enterprise-search plugin for @claude, published in anthropics/claude-tag-plugins, searches connected sources, reads documents and submits relevance feedback. Its skill calls three Glean Client REST API endpoints: `/rest/api/v1/search`, `/rest/api/v1/getdocuments` and `/rest/api/v1/feedback`. The skill's API reference distinguishes real Glean from Glean-compatible backends on several points.

| Point | Real Glean | Compatible backends |
|---|---|---|
| Further endpoints (chat, collections, people, autocomplete) | Part of the full Client API | May not be implemented |
| `requestOptions.facetBucketSize` on search, the maximum facet buckets returned | Required | Harmless where facets are ignored |
| FacetFilter `fieldName` | `datasource`, plus `type`, `tag`, `author`, `last_updated_at` and datasource-specific facets | `datasource`, which is universally supported |
| `documentSpecs` entries on `/getdocuments` | `{"id": "..."}` or `{"url": "..."}` | `{"id": "..."}`, since lookup by url is real Glean only |
| Document text on `/getdocuments` | Omitted unless requested | May always be included |

These differences point to habits that work in both settings. A search request should always carry `facetBucketSize`. A `/getdocuments` request should name documents by ID in its required `documentSpecs` array, which is the preferred form. It should also set `includeFields` to `["DOCUMENT_CONTENT"]` whenever the full text is needed, because real Glean otherwise leaves it out.

Text segmentation varies too. A fetched document's plain text arrives in `content.fullTextList`, in reading order, divided into sections or chunks. Where the boundaries fall is backend-specific, so a client concatenates the segments to rebuild the whole text.